The inventory agent in Anthropic's "Build an agent that thinks across tool calls" example reasons between tool calls, which shows that thinking on Claude Platform is not confined to the opening of a task. Thinking means the reasoning Claude carries out before responding, and in a tool-using agent it can occur again partway through the work. It is not guaranteed every time: with adaptive thinking, Claude determines for each request whether to think, so one conversation can mix turns that have thinking with turns that have none.